Callback parameters in Claude Platform OAuth (beta) arrive in the query string when `auth.claude.com` redirects the browser to `redirect_uri` after approval. `code` is the authorization code for the token endpoint. `state` echoes what the app sent and has to match it. `iss` must be present and equal `https://identity.anthropic.com/users`, whose host is not the endpoints' host. In Python, with `params` holding the query parameters and `sent_state` the stored value:

```python
valid = (
    params.get("iss") == "https://identity.anthropic.com/users"
    and params.get("state") == sent_state
)
```